**Annotated code: fetching a code execution output with the Python SDK**

The snippet below saves a file that the code execution tool or a skill created during a Claude Messages API request. It uses the Files API.

```python
client = anthropic.Anthropic()

file = client.files.retrieve_metadata(file_id)
print(file)

file_content = client.files.download(file_id)
file_content.write_to_file("downloaded_file.txt")
```

**`file_id`.** Take this value from the `bash_code_execution_tool_result` content block of the Messages response that created the file. Do not take it from an untrusted caller. Files belong to the workspace they were uploaded in, and any request in that workspace can reference them, so an ID from outside could point at any file there.

**`client.files`.** This is the stable namespace. Code written earlier may call `client.beta.files`, which in Python SDK releases before 1.2.0 sends the `files-api-2025-04-14` beta header by itself, even with no beta names passed. Staying in the beta namespace avoids the header only on releases that no longer send it, whereas `client.files` is the direct way to drop it.

**`retrieve_metadata`.** The printed metadata includes `downloadable`. It is `true` for files made by skills or the code execution tool. A file that you uploaded yourself is not downloadable, and `download` on it ends in a 400 error.

**`download` and `write_to_file`.** The first call returns the content and the second writes it to the local path given. If the output is a supported image, video or audio file downloaded on the Claude API, it arrives with signed C2PA Content Credentials, whether code execution produced it directly or through a skill.